**Cleaning up after a session ends**

Yuki's launch script creates a scratch database for every Claude Code session, and she wants it removed afterwards. Handing off with `exec` doesn't keep her teardown trap alive, so she needs Claude Code to run in the background while the script waits.

In a Claude Code self-hosted environment (public beta on Team and Enterprise plans), a wrapper script can do this, provided the child keeps its stdin, the runner's channel for token rotations and session-end signals. A bare `&` cuts it, and API calls that use the OAuth token fail with `401 authentication_error` once it expires after roughly 30 minutes. Yuki saves stdin on file descriptor 9 and re-attaches it:

```bash
exec 9<&0   # the runner uses 3, and from v2.1.309 reserves 4 and 5
"$CLAUDE_RUNNER_CLAUDE_BIN" "$@" <&9 9<&- &
CHILD=$!
trap 'teardown' EXIT
wait "$CHILD"
```

Here `teardown` is her own cleanup function.